**Q: I'm new to this. Why does Anthropic think Claude suits agent work and programming on Google Cloud?**

A: Anthropic gives a separate reason for each on its Claude on Google Cloud page. For AI agents, it says Claude "is built for agentic workflows," combining strong reasoning with the conversational quality needed for humans and agents to collaborate. For coding, it says Claude handles complex engineering tasks "that would take hours or days," and it credits this to top-tier performance on code, math, and reasoning. Both are Anthropic's own descriptions of Claude in general, and reasoning appears in both: paired with conversational quality for agents, and with code and math for engineering work.